`credentials` is an option of Anthropic Sandbox Runtime (srt) for environment variables (`credentials.envVars`) and files (`credentials.files`) whose real values the sandboxed command must not read. There are two modes. `mode: "deny"` withholds the value. `mode: "mask"` puts a sentinel, a stand-in value, in its place inside the sandbox, and the proxy substitutes the real value back on egress to the hosts named in that entry's `injectHosts` list. The default for `injectHosts` is `network.allowedDomains`.